# Design note: provider endpoints in Claude Desktop for Foundry and Bedrock

Three September 2026 releases of Claude Desktop changed how its managed configuration handles the endpoints of inference providers.

**Foundry gained a base URL.** Version 2.110.0 (2026-09-15) added `inferenceFoundryBaseUrl`, a string for the Azure AI Foundry base URL, written as `inference.baseUrl` in JSON. It shipped with `inferenceCredentialHelperArgs`, a string array of helper script arguments, and the boolean `scheduledTasksEnabled`.

**The Foundry resource name came under the consent rule.** A bootstrap URL delivers configuration remotely. Endpoint settings such as `inferenceFoundryBaseUrl` already needed the user's consent when a bootstrap URL configured by that user served them. Version 2.2553.0 (2026-09-17) extended this `consentRequired` treatment to `inferenceFoundryResource`. The result depends on delivery:

| Delivery | Behavior from v2.2553.0 |
| - | - |
| Bootstrap URL that the user configured | One prompt after updating, since the resource name is required; declining quits the app |
| Bootstrap URL set by device management | No prompt |
| Bootstrap URL covered by `trustBootstrapDelivery: true` | No prompt |
| Value delivered by MDM | Unchanged |

Older releases accept a served resource name without asking.

**Bedrock gained identity-provider sign-in through a proxy.** Version 2.7032.0 (2026-09-22) added `external-idp` to the values of `inferenceCredentialKind` for the gateway and Bedrock providers. The user authenticates with the organization's OpenID Connect identity provider, configured by `inferenceIdpOidc` and `inferenceIdpAuthFlow`, and the token becomes the Bearer credential. A Bedrock design with this kind must set `inferenceBedrockBaseUrl`, because the token is sent to a token-validating proxy at that address.